**Firecrawl plugin in the Claude marketplace**

Firecrawl is a plugin listed in the Claude marketplace under the tagline "Search and extract web data." Its page offers an "Add to Claude" link, which is how a user brings the plugin into Claude. The listing sits at claude.com/marketplace/plugins/firecrawl-connector and gives a short description of what the plugin does, followed by the names of its 13 tools, among them `firecrawl_search` and `firecrawl_scrape`.